**Jira Cloud REST: list projects, including archived ones. Which endpoint?**

Use `GET /rest/api/3/project/search`. Its `status` parameter takes `live`, `archived` or `deleted`, so `status=archived` selects archived projects. According to the Jira API reference in the jira-api skill of Anthropic's claude-tag-plugins repository, the endpoint also accepts `query`, `typeKey`, `categoryId`, `orderBy` and `expand`.

```
GET /rest/api/3/project/search?status=archived
```

The list is paged. Each response has the shape `{values,startAt,maxResults,total,isLast}`, with the projects themselves under `values` and the other four fields describing where the page sits in the full result.